An organization that wants a day's plugin installs and invocations broken down by user, group or product can group plugin activity in the Claude organization Analytics API. Passing `group_by[]=user_id` yields one row per (plugin, user) pair, `rbac_group_id` yields (plugin, group) rows, and `product` yields (plugin, product) rows. Counts cover only that cut, which is identified by a flat key of the same name as the dimension. These rows are `AnalyticsPluginActivity` objects.